An older Fable or Mythos version cannot guide a 5.1 or 5.2 model. When Claude Mythos 5.1 does the work as executor, `claude-fable-5` fails as its advisor (the model consulted for guidance), while `claude-fable-5-1`, `claude-mythos-5-1`, `claude-fable-5-2` and `claude-mythos-5-2` succeed. Claude Fable 5.1 has the same four options. Moving the executor to Claude Mythos 5.2 or Claude Fable 5.2 removes the 5.1 IDs and leaves only the two 5.2 IDs. This same-or-later restriction is part of model pairing in the advisor tool, in beta on the Claude API.